**Exam problem with solution: how full is the window after a cached Claude API request?**

*Problem.* A recipe assistant on the Claude API uses prompt caching. One response carries these illustrative values in its `usage` field, which every response includes to report what the request consumed:

```json
{
  "input_tokens": 1200,
  "cache_read_input_tokens": 150000,
  "cache_creation_input_tokens": 18800
}
```

(a) How many input tokens occupy the context window, the text the model can reference while responding? (b) How much room remains? (c) How could the developer have estimated the size before sending?

*Solution (a).* Prompt caching spreads the input count over three fields, and the window holds all three. In Python, with `usage` as a dictionary of the values above:

```python
input_in_window = (
    usage["input_tokens"]
    + usage["cache_read_input_tokens"]
    + usage["cache_creation_input_tokens"]
)
# 170000
```

An answer of 1,200 overlooks the cached portions. The input covers the whole request: system prompt, tool definitions and all of `messages`, including tool results, images and documents.

*Solution (b).* The answer depends on the model. Most Claude models offer 1M tokens, the largest size, which leaves 830,000 tokens after this input. Other models offer 200k tokens, which leaves 30,000. In both cases the turn's output, extended thinking included, draws from that remainder. A model's context window and output limit appear in the "All models" table of the Claude Platform documentation.

*Solution (c).* `usage` arrives with the response, so it reports after the fact. The token counting API gives an estimate of a request ahead of sending it.